Before pitching a service that upgrades abandoned open-source packages automatically, a solo developer needs to know whether one hard command-line job costs cents or dollars, and whether every job finishes.

Anthropic's Terminal-Bench 3 runs offer a reference point. On August 27 to 28, 2026, the 74 terminal-agent tasks ran twice per model on Claude Managed Agents at `high` effort, using a custom shell and file editor instead of the built-in tools. Claude Opus 4.7, Claude Opus 4.8, and Claude Opus 5 each spent $8 to $15 USD per task. Costs were re-priced request by request at list prices with the 5-minute prompt cache lifetime.

Claude Opus 4.7 ended 11 of its 148 attempts at its output cap, the limit on generated tokens, so the estimate should allow for attempts that stop there. The developer should then compare models on cost per completed task, using the service's own jobs.